If a Claude API request skips thinking, the step in which Claude works through a problem before answering, or comes back with an error, another part of the request may be in conflict with it. Two request features produce either skipped thinking or an error response, and both are worth checking for: a prefill and a forced tool call.